**Q: My portfolio's dollar value dropped between two periods. Can the TRES plugin tell me whether that was the market or coins actually leaving?**

Yes, from a Balance Trends export (`BALANCE_TRENDS`). The `tres-report-analyzer` skill in the TRES Finance plugin for Claude Code has an analysis playbook that tells Claude to compare Previous Fiat Value with the current value, isolating price change from quantity change.

The same checklist for the `raw_data` tab repeats the Asset Balances checks, such as negative balances and missing prices. It then adds the top 5 positive movers by Amount Change (T) or Fiat Value Change ($), the top 5 decliners, assets that went from positive to zero (fully withdrawn or sold), and new assets (previous = 0, current > 0).